A solo practitioner has connected no research tools and asks for an older rule to be compared with a client's policies. She wonders how far to trust the deadlines in the result.

The policy-diff skill (regulatory-legal plugin, Anthropic's claude-for-legal repository) covers this case. If a red flag appears and status cannot be verified because no tools are connected, Claude is told to place this banner above the header, before any content:

```
⚠️ RULE STATUS UNVERIFIED — I could not confirm this rule is currently in force. Final rules are frequently stayed, enjoined, delayed, or rescinded after publication. Do not treat any compliance date below as binding until you confirm the rule's status at the Federal Register docket or with outside counsel.
```

Every due date is also tagged `[due date per published rule — status unverified]`. She should confirm status at the docket or with outside counsel before treating those dates as binding.